A pulmonary research nurse scanning a spreadsheet of extracted lung-function results stops at FEV1 = 470%. She wonders how many less obvious numbers are also wrong.

Her concern corresponds to failure mode 7, unit/value confusion on numerics, in the catalog of Anthropic's clinical-note-extract skill (anthropics/healthcare repository). The catalog lists three versions: raw and percent-predicted values swapped, pre- and post-bronchodilator values swapped, and implausible values such as FEV1 = 470% passed through. It counts this among the silent failures, which leave no signal in the output that anything went wrong.

The skill prevents it with Rule 7, range-check numerics, and the catalog names a range flag as the structural guard. Workers return a `unit` along with the `value` and `span`, and the validation pass in the calling session runs each field's `check`, which can be a range.